**Cost is still falling, but accuracy dropped**

Picture an unattended eval loop that is cutting a Claude app's cost per request while holding accuracy within noise of the baseline. One round lowers cost again, but accuracy falls further than noise can explain. The loop does not wait for cost to level off; it ends there and delivers a report. Accuracy is acting as a guardrail, a metric that may not regress, and this early exit is built into "until plateau", the recommended mode of `/claude-api hillclimb`.